**Q: Does `client.Beta.Sessions.Events.NewToolRunner()` build its toolset for me the way `EnvironmentWorker` does? I assumed so.**

No, with the session tool runner you assemble the list. This helper runs tool calls for one session of self-hosted Claude Managed Agents (beta, header `managed-agents-2026-04-01`), and it takes its tools through `Tools` in Go, or `tools` in Python and TypeScript.

To build the list, set up an `AgentToolContext` yourself, which defines the working directory and path policy, and pass it to the toolset function:

- Go: `agenttoolset.BetaAgentToolset20260401(env)`
- Python: `beta_agent_toolset_20260401(env)`
- TypeScript: `betaAgentToolset20260401(ctx)`

The runner is called `client.beta.sessions.events.tool_runner()` in Python and `client.beta.sessions.events.toolRunner()` in TypeScript. `EnvironmentWorker` is the helper that manages the context and toolset automatically.